**`--workdir` on macOS**

The `--workdir` flag of `ant beta:worker poll` sets the working directory of a Claude Managed Agents self-hosted sandbox worker (beta). On macOS it should point inside your home directory, since the read-only root volume prevents `mkdir` from creating `/workspace`:

```bash
mkdir -p ~/workspace
ant beta:worker poll --workdir ~/workspace
```

For an agent that uses skills, add this directory's full path to the agent's system prompt. Running `echo ~/workspace` prints that path.